**`permission_policy: always_ask` for built-in tools**

`permission_policy: always_ask` is the per-tool setting in Claude Managed Agents (beta) that lets your client review every call to a built-in tool. Built-in tools run inside the session sandbox, so this policy is the replacement for the Claude Agent SDK's `PreToolUse`/`PostToolUse` hooks on them. Calls that pause for approval are answered with `user.tool_confirmation` events. The `auto` policy works differently: the server evaluates each call, and one that it judges safe runs without ever reaching your client.